When a draft is ready to go out but must first pass the team's checklist, you want verdicts you can trace back to the text. Asking Claude Tag to cite the section behind each call gives you that, since you can then open exactly what it read. A Slack prompt for this names the document and the checklist and sets three possible verdicts:

```text
@Claude review the launch announcement doc against the review checklist, and post one finding per item: met, not met, or unclear, plus the section you based each call on.
```